**`response.content.find` for raw-schema output in the Claude Ruby SDK**

`response.content.find { it.type == :text }` returns the text block of a Messages response, and its `.text` holds the JSON when the request used structured outputs with a raw schema. The comparison is against the symbol `:text`. Passing the string to `JSON.parse` yields a hash whose keys are strings.

```ruby
text = response.content.find { it.type == :text }.text
contact = JSON.parse(text)
p contact
# {"name" => "John Smith", "email" => "john@example.com", "plan_interest" => "Enterprise", "demo_requested" => true}
```

A field is therefore read as `contact["name"]`, using a string key.